A site reliability engineer likes the idea of rules drawn from her Claude Code conversation, but she doesn't want any created without her approval. The `/hookify` command, part of the hookify plugin in anthropics/claude-plugins-official, has Claude present its findings with the AskUserQuestion tool in three questions.

The first, headed "Create Rules", is a multi-select listing the detected behaviors, at most 4, each with a short label such as "Block rm -rf" and a description of why it is problematic. The second is asked for each selected behavior: "Should this block the operation or just warn?", with the options "Just warn" and "Block operation". The third asks "What patterns should trigger this rule?" and shows the detected patterns, which she can refine or add to.